**Finding repositories in large GitHub setups with Claude Tag**

Organizations with many connected GitHub accounts, or with a GitHub App install holding more than 5,000 repositories, got wider search results on October 16, 2026. Private repositories beyond the first 5,000 of an install became findable, and coverage reached as many as 100 connected accounts. The Claude Code 2.1.302 release listed this as an improvement to repository search in Claude Tag admin settings.